**My webhook handler passes the deployment's `depl_` ID to `deployment_runs.retrieve`. A reviewer says that's the wrong ID. Which one should it be?**

The reviewer is right. In Claude Managed Agents (beta), `depl_` identifies the scheduled deployment itself, while each trigger attempt has its own deployment run record with a `drun_` ID. Retrieval takes the run's ID, and a `deployment_run.*` webhook event carries it in `data.deployment_run_id`. Read it from there and pass it to the Python SDK:

```python
run = client.beta.deployment_runs.retrieve(run_id)
```

The raw HTTP form is `GET /v1/deployment_runs/{deployment_run_id}`. The deployment's ID belongs in the `deployment_id` filter when you list runs.